Citations are sub-content blocks, meaning that they sit inside a top-level block, and Claude prompt caching cannot cache blocks of that kind directly. The top-level block is the thing to cache. For citations, the top-level document content blocks that serve as their material are cacheable, so caching those documents is how the two features work together.